Cursor mishandling, connection limits and race conditions are common reasons for API pagination to silently drop results. Anthropic says Claude outlines culprits like these when asked about that bug in Claude.ai, where Claude Sonnet 4.5 provided the analysis as of October 2025. The example illustrates a broader suggestion: have Claude list the scenarios behind specific errors, including timeouts, rate limiting and missing fields, ahead of reading the code. The article "Fix software bugs faster with Claude" calls this identifying failure modes early.